When Claude operates a desktop, your application decides where and how session data is kept: files, keystrokes, mouse actions and screenshots are stored on your side, not by Anthropic. Screenshot images and action requests still pass through the API call for real-time processing, subject to the API and data retention policy. This client-side design is why the computer use tool is zero data retention (ZDR) eligible, though Covered Models have restrictions.